**Q: I've written plenty of demand letters and I usually just start typing. Why does Anthropic's litigation-legal plugin put a whole intake step in front of the draft?**

The demand-intake skill's position is that the value lies in the pre-writing and that the drafting is downstream of it. In this skill from the claude-for-legal repository, the intake exists to force the questions a careless letter skips. It names five: leverage, BATNA (the best alternative a party has if no agreement is reached), downside tolerance, privilege filters and the actual audience for the letter. The skill puts its view bluntly: "A demand letter sent without thinking about those is worse than no letter."